**Once a doc is hosted on Docfarm, can it be changed or tidied up from Claude? I assume there are tools for renaming and deleting too.**

There are. The Docfarm plugin's listing in the Claude marketplace includes eight tools whose names point to editing and managing documents. On the editing side are `get_doc_html`, `patch_doc` and `patch_doc_batch`. On the management side are `list_docs`, `rename_doc`, `duplicate_doc`, `delete_doc` and `update_doc_settings`, so renaming and deleting each have a dedicated tool, as do listing and duplicating. The listing separately says that edits made inside Claude push live updates instantly.